`trade-study-report` is the skill in the claude-for-manufacturing plugin that consumes the variant manifest, the record of design variants and their measured properties emitted by `design-space-explore`. Under the manifest's contract, the skill separately loads the trade study matrix, which holds criteria, weights and scores, along with two further inputs. One is criterion direction, given per criterion, which says whether lower or higher values are better. The other is constraint compliance, meaning whether an option meets the hard requirements. Neither appears in the variant manifest.